The GoMarble plugin for Claude, according to its Claude marketplace listing, connects five ad platforms with four other services. The ad platforms are Meta, Google, TikTok, LinkedIn and Microsoft Ads. The other services are GA4, Shopify, Klaviyo and Search Console. Once these are connected, the listing says, a user can "ask what changed and why."